**What happens to text already streamed when Claude Fable 5 is blocked**

Text that reached the user before a safety classifier stopped Claude Fable 5 stays in the response when the request uses the beta server-side `fallbacks` parameter. The fallback model, such as Claude Opus 4.8, picks up from the partial answer, and a `{"type": "fallback"}` block marks the seam between the two. Python code reads this combined result from `stream.get_final_message()`, and a final `stop_reason` of `"refusal"` signals that the whole chain declined.

```python
from anthropic import Anthropic

client = Anthropic()

def stream_turn(messages, max_tokens=1024):
    with client.beta.messages.stream(
        model="claude-fable-5",
        max_tokens=max_tokens,
        messages=messages,
        betas=["server-side-fallback-2026-06-01"],
        fallbacks=[{"model": "claude-opus-4-8"}],
    ) as stream:
        final = stream.get_final_message()
    if final.stop_reason == "refusal":
        return final  # the whole chain refused
    print("".join(b.text for b in final.content if b.type == "text"))
    return final
```